A QA tester at an online shop is writing unit tests for code that displays a support agent's conversation. She has been guessing at sample data and wants something shaped like a real response.

The code under test reads from the Stream Events endpoint of Claude Managed Agents (beta), `GET /v1/sessions/{session_id}/events/stream`, which returns a session's events as server-sent events. The documented example of a 200 response event is a user message, and it makes a suitable fixture:

```json
{
  "id": "sevt_011CZkZGPp1iBcp4kaQSihUm",
  "content": [
    {
      "text": "Where is my order #1234?",
      "type": "text"
    }
  ],
  "type": "user.message",
  "processed_at": "2026-03-15T10:00:00Z"
}
```

Here the customer's question sits in a text block inside `content`. A user message is only one of many event types on this stream, so her tests should also cover events whose `type` is something other than `user.message`.